**Q: I trimmed my cloudflared command down while setting up an Anthropic MCP tunnel with manual credentials, and now every single request comes back 503. Any idea why?**

Check whether you removed `--url`. In the manual-credentials flow used by the `/create-docker-mcp-tunnel` command, no ingress rules are pushed from the server side, so cloudflared, the outbound tunnel agent, has no local target unless you give it one. Without the flag, it answers every request with 503. The Compose service needs this command:

```yaml
    command: tunnel --no-autoupdate run --url http://localhost:8080
```

`http://localhost:8080` is Anthropic's mcp-proxy, which listens on port 8080. That address reaches the proxy because the cloudflared service also sets `network_mode: "service:mcp-proxy"`.